A campus parking app looks up permit prices by zone name, and occasionally the Python lookup finds nothing: the app received "North Lot" where the price table says "North lot". The zone comes from Claude Opus 4.8 through structured outputs, the Claude Platform feature that constrains output to a JSON schema, using an `enum` (a fixed list of allowed values).

On Claude 5.5 and earlier models, structured outputs don't guarantee the capitalization of string `enum` and `const` values. That holds for JSON outputs and for strict tool use (`strict: true` on tools). The application should compare values case-insensitively:

```python
ZONES = ["North lot", "South lot", "Visitor bay"]
BY_LOWER = {z.lower(): z for z in ZONES}

def canonical_zone(value):
    return BY_LOWER[value.lower()]
```

The schema needs matching care. Avoid enum values that differ only in capitalization, since "North lot" and "North Lot" would be indistinguishable in this comparison.